**Do I need a paid plan for the AI Fluency course exercises?**

No. The activities in Claude Academy's "AI Fluency: Framework & Foundations" course can be completed without any paid subscription. You do need a language model to practice with, because the course has you work directly with one as you learn. To use Claude, Anthropic's AI assistant and the one featured in the course examples, visit claude.ai and create a free account. Using another AI chatbot of your choice is allowed as well, since the skills taught carry across different AI systems.